**Q: Screenshots are the only way Claude learns about the state of my desktop, correct?**

Not quite. The computer use toolset (`computer_toolset_20260801`) has three member tools that observe the screen, and your application answers each one differently.

- `screenshot` has the input `{}`. You return an image of the entire display.
- `zoom` has the input `region: [x0, y0, x1, y1]`, where the first pair is the top-left corner and the second is the bottom-right corner. You return an image of that area alone.
- `cursor_position` has the input `{}`. You return text that gives the cursor's current `[x, y]` position, for example `X=512, Y=384`.

Two of the three produce images, so remember that `cursor_position` expects a text result.